Each Friday, a release engineer named Aiko publishes a fresh revision of her team's report-formatting capability and prunes an outdated one. Her pruning step passes the same ID that publishing used, which is the wrong first argument.

Skill versions in the Anthropic TypeScript SDK's beta namespace split their arguments two ways. `client.beta.skills.versions.create(skillID, { ...params })` calls POST /v1/skills/{skill_id}/versions and returns `BetaSkillVersion`, and `list(skillID, { ...params })` calls GET on that path and returns `BetaSkillVersionsPageCursor`. By contrast, `retrieve(version, { ...params })` and `delete(version, { ...params })` begin with the version. They call GET and DELETE on /v1/skills/{skill_id}/versions/{version} and return `BetaSkillVersion` and `BetaDeletedSkillVersion`.

```ts
const added = await client.beta.skills.versions.create(skillID, { ...createParams });
const pruned = await client.beta.skills.versions.delete(version, { ...deleteParams });
```